**`parent_organization_member_updated`**

In the Claude Compliance API feed (`GET /v1/compliance/activities`), this activity type records that a parent-organization admin role was granted or changed for a user. Its `action` field separates the cases: `added` means the user was newly granted the role, `role_changed` means an existing role was changed, and the third possible value is `unspecified`. The `role` string is the role the user now holds on the parent organization.